A Terraform change at a music-licensing search assistant has cut off access to the bucket holding its clients' retained prompts and responses. The engineering manager asks how long the team has.

Under Enterprise Frontier Safeguards (EFS), in beta on Claude Models on Google Cloud (Google managed), an unavailable bucket sets two limits running:

- **Up to 24 hours:** This is the grace period, and it may be shorter. Afterward, requests to the models that EFS covers are refused for the end customers who use that bucket.
- **72 hours:** Any record that can't be written within this time is lost.

Neither figure is a reason to wait. The team should restore access to the bucket and tell its Anthropic account team right away.